**Q: I administer Claude for our company. Can I decide which desktop extensions people are able to install in Claude Desktop, and hand out our own?**

Yes, if you are an Owner or Primary Owner on a Team or Enterprise plan. Desktop extensions are one-click packages for local MCP (Model Context Protocol) servers, and you have two controls over them. First, you can enable or disable public extensions according to your organization's security standards, with an allowlist determining which specific ones members can access. Second, you can upload custom extensions that your team installs with one click. Together they let you offer only what the team needs. One caveat: enterprise policy controls at the user-machine level override these in-app controls.